Invoices at an accounting software company began showing wrong totals on Tuesday. A tech lead asks the obvious question of what changed that day, and finds that many teams shipped something.

Anthropic's article "Fix software bugs faster with Claude," published October 28, 2025, lists reviewing recent code changes as one conventional debugging method. The developer examines recent commits, dependency updates and configuration changes that coincided with the issue, digging through Git histories, pull request discussions and deployment logs.

According to the article, thorough analysis of this kind can identify root causes. Two things make it hard. Modern deployment means dozens of changes reach production daily across multiple services. Complex issues also span repositories and require understanding interactions between seemingly unrelated modifications. The tech lead's cause may therefore lie in how two changes interact rather than in one commit.